`ZOOM_MEETING_NUMBER` is the environment variable that holds the meeting identifier in the iOS Meeting SDK reference of the partner-built Zoom plugin, found in Anthropic's anthropics/knowledge-work-plugins repository. Its requirement is marked "Join/start", meaning that it is needed when joining a meeting or starting one. Three places can supply the value: the Zoom invite, the Zoom web portal or the Meetings API.